**Repo name and folder paths for the Managed Agents chat examples, please.**

The repository is `anthropics/claude-quickstarts` on GitHub. It contains three complete, runnable chat applications for Claude Managed Agents (beta), each paired with a different chat framework:

- `managed-agents/chat-sdk` is a research analyst in a browser chat built with Vercel's Chat SDK.
- `managed-agents/assistant-ui` is a spreadsheet analyst in a chat built from assistant-ui primitives.
- `managed-agents/copilot-kit-ag-ui` is a personal finance assistant in a CopilotKit chat that uses the AG-UI adapter.

In all three, the framework draws the chat while a managed session (a running agent instance) works server-side, keeping the transcript, running tools in a sandbox, and streaming events for the front end to render.